Before adding a per-project or per-team view to a Claude spend dashboard, confirm what the organization has access to, because the beta Usage and Cost Analytics API rejects these requests otherwise. Project views need a Claude Enterprise organization with project tag access; without it, `claude_project_id` and project tags yield `400` whether grouped or filtered. Those rules extend to chat and session tags, and parent organization keys have their own. Team views use `rbac_group_id`, which errors where teams are unavailable.